**Q: I just opened the spreadsheet from the corporate-legal `/tabular-review` skill and some cells are yellow or gray. What do the colors mean, and where are the quotes?**

The colors show each cell's state. In spreadsheets from the `/tabular-review` skill (anthropics/claude-for-legal repository), white means `answered`. Yellow means `unclear`, where text exists but couldn't be classified confidently, or `needs_review`, where a human must make the call. Gray means `not_present`: the document was read and the clause isn't there. As for the quotes, every data column is paired with a hidden source column that holds the supporting quote and its location. Hovering over a visible cell also surfaces the quote, through a cell comment in Excel or a note in Google Sheets.